A reviewer at an equity research firm, Tomasz, opens a junior's spreadsheet and finds every revenue line wrapped in nested IF statements. He cannot quickly tell which growth rate is being applied. Anthropic's dcf-model skill, in the anthropics/financial-services repository, gives Claude a different pattern for discounted cash flow (DCF) models. Revenue for each year points at a consolidation column, a set of cells whose INDEX formulas fetch the chosen scenario's assumptions, and not at the Bear, Base and Bull blocks themselves:

```
=D29*(1+$E$10)
```

Here D29 is prior-year revenue, and $E$10 is the consolidation cell containing the INDEX formula for FY1 growth. According to the skill, this is cleaner than embedding IF statements in every projection formula, and it makes it much easier to audit which scenario assumptions are being used.